If `CLAUDE_CODE_MCP_TOOL_IDLE_TIMEOUT` would abort one MCP server's idle tool calls earlier than you want, Claude Code v2.1.203 or later lets you put a floor under the idle window for that server alone. The idle timeout then can't end its calls before the floor is reached. The floor comes from the server's `timeout` field in `.mcp.json`, provided the value is 1000 or higher.